`showClearContextOnPlanAccept`, `showThinkingSummaries`, `showTurnDuration` and `spinnerTipsEnabled` are Claude Code settings that change what you see during a session. `showClearContextOnPlanAccept` shows a "clear context" option on the plan accept screen. `showThinkingSummaries` displays summaries of Claude's thinking instead of a collapsed stub. `showTurnDuration` can hide the "Cooked for" duration after each response, and `spinnerTipsEnabled` can hide tips in the spinner while Claude works. Any settings file can hold them: user, project, local or managed.